A compaction summary for a deep-research agent on the Claude Messages API can be given a fixed shape. First comes the user's original question, verbatim and complete, wrapped in `<original_question>` and `</original_question>` tags. After it come key sources found, data extracted, partial answers and remaining work, written with no tool calls. The summary also carries this exact sentence: "Provide your final answer wrapped in <result> and </result> tags." The Claude Cookbook's Python agentic search harness demands this shape in a string named `COMPACT_INSTRUCTIONS`, passed as `instructions` on the `compact_20260112` edit (beta `compact-2026-01-12`).